**I'm new to the TRES Finance plugin for Claude Code. How does it find out which reports exist, and how does it start an export?**

The plugin's tres-cost-basis skill uses two GraphQL queries. First, `availableReportTypes` lists the available exports:

```graphql
query AvailableReports {
  availableReportTypes {
    name
    exportType
    entitiesType
    llmDescription
  }
}
```

The export is then triggered through the `organizationBalance` query, which takes four export parameters: `exportName`, `exportFormat`, `currency` and `outputFormat`. The skill's example variables request an Excel-format file:

```json
{
  "exportName": "Cost Basis Stack Per Asset - April 2024",
  "exportFormat": "COST_BASIS_STACK_PER_ASSET",
  "currency": "usd",
  "outputFormat": "XLSX"
}
```

Here `exportFormat` holds the report type and `outputFormat` holds the file format. Afterward, Claude polls the `report` query until `status` is `"DONE"` before sharing a download link.